A reviewer who wants to see what a flagged message actually said will not find it in the Safety Case itself. No prompt text and no response text is held in a Safety Case, and the same goes for a Safety Notice. To read the flagged message with the beta Safety Cases API (part of the Compliance API) on Claude Platform, the caller gets an access token.